# Lab exercise: compare an explicit task with the default task

**Goal.** Observe how Anthropic's Python orchestration mode example (`orchestration_mode.py`, model `claude-opus-5-6`) handles two prompts on the same codebase. Orchestration mode is a session switch under which the model delegates substantive work to parallel subagents through a tool named Workflow.

**Before starting.** The agents work in whichever directory the script is launched from. Their bash tool has no sandbox, and the exposure is not confined to one agent: during fan-out several agents run side by side, each executing model-written commands directly on the local machine. Pick a directory and an environment that you are comfortable exposing. Fan-out also multiplies token usage, and this lab runs it twice.

**Part A.** From the root of the repository to be reviewed, pass a task as the first argument:

```bash
python orchestration_mode.py "Review this repository for flaky tests and propose fixes."
```

**Part B.** Launch the script again from the same place with no argument. This code picks the task:

```python
task = (
    sys.argv[1]
    if len(sys.argv) > 1
    else "Explore the current directory, then give a thorough review: what it does, "
    "code-quality issues, and concrete improvements."
)
```

Part A uses `sys.argv[1]`. Part B falls through to the built-in request for a general review of the current directory.

**What to record.** In both runs the mode starts on, so the expected sequence has three stages. The model first issues a few bash commands to scout, then calls Workflow without being asked, and finally merges the subagents' reports into one answer. For each run, note how many subagents were dispatched and how the final answer differs between the narrow flaky-test request and the broad default review.